**Connector Name field**

**Name** is the short identifier of a connector, the link between Claude and a Model Context Protocol (MCP) server, in Claude for Government. It may contain only letters a to z in either case, digits, hyphens, or underscores. Claude Desktop shows it to members with the capital letters the administrator typed. If the name is already used at the same level, even with different capital letters, the new connector replaces the existing one, tool policy included.